Some Claude models come with a requirement of 30-day data retention, and for them the default is storage that Anthropic operates. This is called Anthropic-managed storage, in contrast to the customer-owned bucket that Enterprise Frontier Safeguards (EFS, in beta) requires. In the Claude Console, workspaces that use it are the ones on the card labeled **Anthropic managed**.